**I remember Anthropic quoting a survey saying roughly four in five manufacturers still enter data by hand. Am I remembering that right?**

Yes. When Anthropic announced Claude for Manufacturing on November 12, 2026, it cited a 2025 survey by the Manufacturing Leadership Council in which 79% of manufacturers said they enter data manually. The figure belongs to that survey and reflects what the manufacturers reported about themselves. Anthropic used it to back up its point that manufacturing teams can spend much of the day gathering information. Its argument was that if Claude carries each process to the point of review, an estimator can focus on the price, a quality engineer on the fix, and a technician on what to check first.